**What memory migration copies and where it puts it**

Memory migration, where Anthropic has turned it on for an organization and `importThirdPartyHistoryIntoOrgUUID` is deployed, copies two things from Claude (third-party), the Claude Desktop setup on a cloud provider: the memory notes Claude kept for the user, and the project memory of migrated projects. The notes are copied word for word, and the user neither selects nor reviews them. They land in Claude Enterprise on the same computer, as the user's memory there and as each migrated project's memory. Because Claude Enterprise tasks can read them, their content can reach Anthropic with those tasks.